A resume with its company names removed becomes unreadable, which is why employers survive a step that hides a candidate's name, photo, address and schools. Leaving them in lets some signal through, and Anthropic's hiring-screener skill says as much. Its answer is to direct Claude's judgment to what the person did at each company rather than to the brand. This exception belongs to the anonymization pass that the skill, part of the small-business plugin, runs before scoring.